Three high-risk sessions in 24 hours is the threshold at which a self-hosted Claude Managed Agents server can stop an agent on its own. The pause lasts until an administrator resumes the agent. This happens only if you have turned on automatic pause in risk detection, the feature whose checks rate sessions by risk; you also have the choice of pausing a flagged agent by hand.